**I'm looking at the email-agent demo in anthropics/claude-agent-sdk-demos. What exactly is a "listener" there? Some kind of config file?**

It's code, not configuration. In the email-agent demo from the `anthropics/claude-agent-sdk-demos` repository, a listener is a TypeScript file that responds to email events, such as a new message arriving. Besides running ordinary TypeScript logic, a listener can spawn a Claude subagent on demand by calling `context.callAgent()`, where `context` is the object the demo passes to the listener's handler. The subagent answers with structured output, and the listener uses that output to decide what to do with the email. One caution: the demo's Finance Email Labeler example marks its `callAgent()` path as applying "when callAgent is implemented".